**Q: How does the claude-for-legal impact assessment decide which risk category an AI system belongs in? Does it use one scale for every law?**

A: It works regime by regime. For each applicable regime, the `aia-generation` skill in Anthropic's AI Governance plugin has Claude research that regime's own tier taxonomy, such as prohibited / high-risk / limited / minimal, or whatever equivalent the regime uses. Claude then finds the criteria for each tier, citing primary sources with pinpoint references, and places the system in a tier according to its function, the affected parties and how consequential its decisions are. Prohibited practices get special handling: any possible match is treated as critical and flagged immediately. The classification and the cited authority go into the assessment output.